**Saving a brewery's batch reports to disk**

A brewery-management app uploads fermentation logs, and an agent on a self-hosted Claude Managed Agents server writes several reports, some named `summary.pdf`. The developer needs a Python routine that saves them all locally.

The Files API, in preview on self-hosted servers, lists a session's files by `scope_id`. That list also holds the app's own uploads, which can't be downloaded, so the loop checks `file.downloadable`. File names can repeat, so each output is saved under its ID:

```python
client = Anthropic()
session_id = os.environ["SESSION_ID"]
betas = ["managed-agents-2026-04-01", "self-hosted-files-2026-12-09"]

for file in client.beta.files.list(scope_id=session_id, betas=betas):
    if file.downloadable:
        with client.beta.files.with_streaming_response.download(
            file.id, betas=betas
        ) as content:
            content.stream_to_file(file.id)
        print(f"Saved {file.filename} as {file.id}")
```

The routine runs after waiting for `session.files_synced` and checking `session.error` events.